A reconciliation analyst started two exports that both seemed to be accepted. One later failed, and the other has been running with no end in sight.

The tres-report-create skill of the TRES Finance plugin for Claude Code covers both cases. A trigger that returns 200 but yields a report with `status: ERROR` ("must select exactly one …" or "required …") means the generator needs an extra filter. Claude uses `introspect` to find the matching argument name, fetches valid values from its list query, such as `assetClass` or `internalAccount`, adds exactly what is required and re-triggers.

A report that stays `IN_PROGRESS` indefinitely means a data prerequisite is missing, such as a commit snapshot. In that case Claude tells the analyst what is missing and suggests an alternative report.